A trial operations manager has to budget for recruitment and needs one number: how many participants must actually be signed up, given that some will quit. After a successful sample size calculation, the clinical-trial-protocol skill in Anthropic's anthropics/healthcare repository tells Claude to report three figures. These are the sample size per arm (`n_per_arm`), the unadjusted total (`n_total`) and the total adjusted for dropout (`adjusted_n_total`). The dropout-adjusted total is the final enrollment target, so that is the manager's number:

```
• Final Enrollment Target: [adjusted_n_total] participants
```

The message, headed "Sample Size Calculation Complete", also shows the dropout percentage used in the adjustment. It tells the user that the results will be incorporated into Section 9.2 (Sample Size Determination) of the protocol.